**Lookup sheet: which span answers which question in Claude API tracing**

API tracing makes the Claude API export OpenTelemetry spans, each a record of one operation, to a destination that you add. OpenTelemetry export left beta on December 16, 2026, when the telemetry destinations API dropped its requirement for the `telemetry-destinations-2026-08-11` beta header.

| Question | Span to read | Added |
|---|---|---|
| Which model did the advisor tool call, and how many tokens did it use? | `anthropic.model_request`, one for each advisor call | December 16, 2026 |
| What happened to a request sent to `POST /v1/chat/completions`? | `anthropic.chat.completions.create` | December 15, 2026 |
| What did the API send to my MCP server? | An MCP client span for each request or notification | December 15, 2026 |

**Advisor tool.** The span for each call that the advisor tool makes to its model holds the advisor's model and its token usage.

**OpenAI-compatible endpoint.** Check the destination's content setting when an application uses this endpoint. A destination set to Full content receives the prompts and responses of these requests in addition to their spans.

**MCP servers.** Coverage includes operations such as `initialize`, `tools/list`, and `tools/call`, and it applies on the Messages API and in Claude Managed Agents sessions. The MCP (Model Context Protocol) server receives a `traceparent` value that references the client span.

**Google Cloud.** Claude Models on Google Cloud (Anthropic managed) gained API tracing on December 15, 2026. There, a person with the `roles/claude.admin` role adds the OpenTelemetry destination, using either the Claude Console or the Admin API, and the API then exports spans for requests to it.